Suppose two credentials overlap in a way that didn't return `409`, and Claude calls a URL that both match. Claude Tag sends one of them, and you have no way to select it when both sit at the same level. A related hazard is an allow entry for the same requests, which can strip the credential in some channels and so shouldn't be added. In the beta Claude Tag API for Claude Enterprise organizations, the ranking that settles multiple matches is called the order of precedence.